**Q: We just connected our SIEM to Claude for Government, and I set `since` to three months ago to backfill. The Compliance API only gave me about a month. Did I format the date wrong?**

Your date is probably fine. The Claude for Government Compliance API serves only the most recent 30 days of activity. When the lower time bound, such as `since` or `created_at.gte`, is earlier than that, the API treats it as 30 days ago. A `since` value three months back therefore returns the same range as one set exactly 30 days back.

To hold a longer history, have a scheduled job poll the endpoint and forward each event to your SIEM or log management system while the event is still inside the 30-day window.